**Q: What's the warning at the bottom of a reg-gap-analysis memo about, and where should I start checking?**

It is a citation-verification note, which the reg-gap-analysis skill in Anthropic's privacy-legal plugin (claude-for-legal repository) adds at the close of its output. The note says the citations were generated by an AI model and have not been verified against a primary source, and that AI-generated citations are sometimes fabricated or misquoted.

Before relying on any regulation, statute, guidance or enforcement action, the reader is told to check it for accuracy and current status against a legal research tool: Westlaw, the firm's research platform or the issuing authority's website. Each citation's tag shows where it came from. Those with `verify` tags, such as `[web search — verify]`, carry higher fabrication risk and should be checked first.